Aikido Security, a plugin for Claude Code, works out on its own which files were generated or changed during the current session. It then runs a full security scan on those files. A single request can cover up to 50 files, which is the plugin's limit per scan request.